**Does hooking into every call on my Claude browser driver require some plugin API I haven't found?**

Ordinary subclassing does the job. In the browser toolset of Anthropic's Python and TypeScript SDKs (beta), the actions Claude calls, such as `navigate` or `screenshot`, are named members. Subclass your driver, override `execute`, and call the parent's `execute` inside it. Lines above that call form a before hook, and lines below it form an after hook.

```python
class WrappedBrowser(MyBrowser):  # MyBrowser is your existing driver
    def execute(self, context, name, input):
        # before hook
        result = super().execute(context, name, input)
        # after hook
        return result
```

The override has a side effect: the SDK now counts every member as implemented. Disable any member your driver can't serve through `configs` before you use the subclass.